The Agent Proxy is the part of Claude Tag that injects the Sentry credential when the Sentry connector is in use. It does this at the network boundary, outside the sandbox. The credential in question is the API key from Sentry that was entered in the "Claude's auth token" field of the connect form when the connector was added.